Before scheduling a migration away from Claude Haiku 4.5, a developer needs two pieces of information: the model's lifecycle status and the retirement commitment attached to it. For Claude Haiku 4.5, a legacy model, the commitment is retirement not sooner than October 15, 2026. The same two items are recorded for every other Claude model in one location, https://platform.claude.com/docs/en/about-claude/model-deprecations, which is the Model deprecations page.